**Is there one generic start/end pair I can read from any Claude API citation?**

There isn't. The fields that locate the cited passage depend on the citation's `type`, so check that value first:

| `type` | Document | Start field | End field |
| --- | --- | --- | --- |
| `char_location` | Plain text | `start_char_index` | `end_char_index` |
| `page_location` | PDF | `start_page_number` | `end_page_number` |
| `content_block_location` | Custom content | `start_block_index` | `end_block_index` |

Custom content means a document that you supply as your own list of text blocks. Character and block indices count from 0, and page numbers count from 1. The end value is exclusive in all three types. If you want a uniform pair in your app, map these fields to it after branching on `type`.